An admin at a university department deleted an archived Claude usage report, yet its entry still shows in the organization's list. He wonders whether the deletion worked at all.

The `claude_insights_report_deleted` activity in the Compliance API feed (GET `/v1/compliance/activities`) answers this through its optional boolean `purge_confirmed`, which states whether the Smart Report also left the organization's report list.

```json
{ "type": "claude_insights_report_deleted",
  "report_id": "insr_01HX...", "purge_confirmed": false }
```

With `false`, the report's document is gone but the list entry was not removed, which can happen when, for example, the report was unarchived at the same moment. The entry may keep appearing until a later delete succeeds. Events recorded before `purge_confirmed` existed leave it unset, so a missing value on an older event says nothing about the list either way.